**Q: Activity Feed is quoting my own input back at me**

Response from the Claude Compliance API: `Invalid activity_id format: 'activity_invalid123'`. I never sent a parameter called `activity_id`. What is it complaining about?

**A:** Look at your `after_id` or `before_id`. The Activity Feed returns this 400 `invalid_request_error` when one of those values is neither a cursor that the API issued nor a well-formed activity ID. The text in quotes echoes the value you sent, so search your code or configuration for it; a leftover placeholder would produce exactly this. To page safely, take `first_id` or `last_id` from the previous page, pass it along untouched, and end the loop once `has_more` is `false`.